At least one connected data source in the workspace, plus a sign-in with a work account, is what a user needs to get started with a certain data agent in the Claude marketplace. The link to connect a source can come from the agent itself. These setup steps are the ones given in the listing for Coefficient SuperAgent.